**Q: So if I edit a product description, Reversia retranslates it by itself and I don't have to kick anything off. Have I understood that correctly?**

You have. Reversia, the Claude-based translation app for Shopify, monitors each merchant's store in real time. When content is created or updated, the platform detects the change and triggers a new Claude translation within 1 to 3 minutes, with no manual intervention, according to Anthropic's case study on the company.

As for the infrastructure, the pipeline runs on Google's Cloud Run, with Cloud Tasks managing job priority. The app is fully native to Shopify, so merchants manage everything from within their existing admin.